Long after installation, a team running a Claude Enterprise MCP tunnel will need to ask an Owner for another setup token, even though a running install doesn't use one. The reason is a credential that reaches the end of its life after 5 years if the setup component of the tunnel stack created it, and whose replacement depends on a new setup token. This is the certificate authority (CA), whose job is signing the server certificate.